# Troubleshooting: the build breaks after installing `Anthropic` 13.0.0

Version 13 of the C# SDK for the Claude API sends API version `2026-10-21`. It turns `MessageParam` and `BetaMessageParam`, which were plain classes in v12, into unions of three role classes. The symptoms below come from that change.

**`Role.User` can't be resolved.**
The `Role` enums are gone from both `Anthropic.Models.Messages` and `Anthropic.Models.Beta.Messages`. Delete the assignment and name the class for the role, which converts to the union implicitly.

```csharp
// v12
Messages = [new() { Role = Role.User, Content = "Hello, Claude" }],

// v13
Messages = [new UserMessageParam { Content = "Hello, Claude" }],
```

Passing the text to the constructor, as in `new UserMessageParam("Hello, Claude")`, is an alternative.

**`MessageParamContent` isn't found.**
Its new name is `MessageContentParam`. The beta counterpart went from `BetaMessageParamContent` to `BetaMessageContentParam`.

**A block list is rejected as a system message's `Content`.**
System messages have dedicated content classes, and neither `List<ContentBlockParam>` nor `List<BetaContentBlockParam>` converts to them any longer.

| Content class | Accepts |
| --- | --- |
| `SystemMessageParamContent` | A string or a list of `TextBlockParam` |
| `BetaSystemMessageParamContent` | A string or a list of `SystemMessageContentBlock` |

Change the list's element type to match, or supply a string.

**`ClearAt` or `OutputConfig` is missing.**
Only `BetaSystemMessageParam` has these two properties in v13. A beta user or assistant message can't carry them, so set them when you construct the beta system message.